**Typing text versus a thinking indicator**

A designer named Leila has mocked up two panels for a trip-planning assistant: one where the reply types itself out, and one where the agent's reasoning scrolls by. The assistant is built on Managed Agents on Amazon Bedrock.

The Stream Events endpoint in the beta Claude API supports her first panel but not the second. Its `event_deltas[]` query parameter requests best-effort previews of events still being produced, and the two accepted values behave differently. `agent.message` streams `content_delta` fragments, which can fill the reply panel:

```http
GET /anthropic/v1/sessions/{session_id}/events/stream?event_deltas[]=agent.message
```

The value `agent.thinking` is start-only. It signals that the agent has begun extended thinking, and the `agent.thinking` event itself concludes it. Leila can replace the reasoning panel with an indicator that turns on at the start signal and off when that event arrives.